**I know a good report when I see one, but I can't put the criteria into words. How do I get a rubric for a Claude Managed Agents outcome out of that?**

Start from a report you already consider good. Give Claude that known-good artifact, ask it to analyze what makes the content good, and then convert the analysis into a rubric, the markdown list of scoring criteria that every outcome requires. This route often produces better results than writing criteria with no example to start from. As you convert, keep each criterion explicit and gradeable, because the grader scores them independently. Outcomes belong to Claude Managed Agents, which is in beta under the header `managed-agents-2026-04-01`.